**Can I stop the API from throwing away my cache just to remove a few tokens of tool output?**

Set a floor on how much gets cleared. In Claude API context editing (beta header `context-management-2025-06-27`), the tool result clearing strategy `clear_tool_uses_20250919` invalidates cached prompt prefixes whenever it clears content, and a cache write charge follows. The optional `clear_at_least` parameter ensures that a minimum number of tokens is cleared each time, so the savings justify the invalidation. In the Python SDK, this argument to `client.beta.messages.create(...)` asks for at least 5,000 input tokens per clearing:

```python
context_management={
    "edits": [
        {
            "type": "clear_tool_uses_20250919",
            "clear_at_least": {"type": "input_tokens", "value": 5000},
        }
    ]
},
```

Pass `betas=["context-management-2025-06-27"]` in the same call.